# Questions and Answers: Working on an MCP TypeScript SDK v2 Server

These answers follow the Node/TypeScript guide for v2 of the MCP (Model Context Protocol) TypeScript SDK (`@modelcontextprotocol/server`), which belongs to the mcp-builder skill in Anthropic's anthropics/skills repository.

**Why does the server lack its API key when a test script launches it over stdio?**
`StdioClientTransport`, the client transport that starts the server as a child process, passes along only a safe default environment of `PATH`, `HOME` and similar variables. Any API key or other setting must be supplied explicitly through `env`. The usual pattern spreads the defaults from `getDefaultEnvironment()` and adds the server's own variables:

```typescript
env: { ...getDefaultEnvironment(), EXAMPLE_API_KEY: process.env.EXAMPLE_API_KEY ?? "" }
```

**Which tools should a self-check call?**
The guide says to call read-only tools, using realistic arguments, and to confirm that one invalid input is rejected.

**What should a rejected input look like?**
It must return as a tool error that the model can read. A test confirms this by asserting that the result's `isError` is `true`:

```typescript
const invalid = await client.callTool({ name: "example_search_users", arguments: { query: "j" } });
assert.equal(invalid.isError, true, "a one-character query should be rejected");
```

**How do clients learn that a tool was switched off?**
`registerTool` returns a handle, and calling `disable()` on it sends `notifications/tools/list_changed`. The same notification goes out for `enable()`, `update()` and `remove()`. Servers behind `createMcpHandler`, the HTTP handler, publish changes through the handler instead, because each request there has its own server instance.

**Do resources and prompts behave the same way?**
Yes. The handles that `registerResource` and `registerPrompt` return send their matching `list_changed` notification when they are changed.